Messages from one of a user's projects to another of that same user's projects became possible for third-party (3P) deployments in Claude Desktop v20.24353.0, released on 2027-01-05. Claude can send them once three conditions hold. The user has allowed it, the administrator has turned on `projectCoordinatorEnabled`, and the administrator has also turned on the new setting, which starts out off: `projectMessagingEnabled`.